**Is `amount` in `usage.list_cost` a float in dollars? My Claude Managed Agents cost report formats it with a dollar sign and the totals look a hundred times too high.**

It is neither a float nor dollars. On a Managed Agents session, `usage.list_cost` has the shape `{amount, currency}`, and `amount` is an integer string in minor units, meaning cents. A value of "500" is $5, and "1275" is $12.75. Parse the string as an integer, then divide by 100 for display in dollars.

The figure is cumulative for the session and prices consumption at public list rates. A session `budget` uses the same unit: its amount is also in cents.